A travel-booking chatbot is resold to regional agencies. Its codebase reaches Claude through Amazon Bedrock in mixed ways: older services use `InvokeModel`, the live chat streams through `Converse`, and a new service uses `bedrock-mantle`. The team fears that tagging requests by agency means rewriting everything onto one interface.

No consolidation is needed. User profiles, whose IDs attribute requests to end customers, work on Claude in Amazon Bedrock (`bedrock-mantle`). On Claude on Amazon Bedrock (`bedrock-runtime`), they work with the Messages API, `InvokeModel`, and `Converse`, streaming included.

Each service sends the ID in the request body. `InvokeModel` takes `user_profile_id` at the top level, while `Converse` takes it in the `additionalModelRequestFields` object. The exceptions are requests for Claude Opus 4.1 and batch inference jobs, where the ID is left out. The AWS accounts sending IDs must be linked to the organization that creates the profiles.